The ceiling of the longer-TTL lever is the most that a Claude API application can gain from a longer prompt-cache time to live (TTL) on its real traffic. It comes from the TTL walk, a simulation that sorts logged request timestamps and scores a hit for every gap to the previous request that is <= TTL. The walk is run once for each cache TTL the platform offers, and the difference between the durations is the ceiling.